**Where shadow adoption comes from**

Most shadow adoption, the use of agents outside security's view, starts because the sanctioned path is slow and people route around it. That is the argument of Jason Clinton, Anthropic's Deputy CISO, in "Zero risk isn't the job: a CISO's guide to agentic AI." He draws a distinction: when a compliance analyst builds the tool they need in a place visible to security, that does not count as shadow adoption. His example comes from inside Anthropic, where non-engineers used Claude Code and an internal platform for hosting business apps to build the Governance, Risk, and Compliance (GRC) agents.